An indie game studio is writing a Go helper for balancing levels. Claude should research comparable games online, run commands on the designer's machine, edit level files and crunch numbers, and the first draft defines four custom schemas for these jobs.

Anthropic-defined tools already cover all four, and the Anthropic Go SDK declares them without any schema. Every entry in `Tools:` is a `ToolUnionParam` with one `Of*` field pointing to an empty, version-suffixed struct:

```go
Tools: []anthropic.ToolUnionParam{
    {OfWebSearchTool20260318: &anthropic.WebSearchTool20260318Param{}},
    {OfBashTool20250124: &anthropic.ToolBash20250124Param{}},
    {OfTextEditor20250728: &anthropic.ToolTextEditor20250728Param{}},
    {OfCodeExecutionTool20260120: &anthropic.CodeExecutionTool20260120Param{}},
},
```

Field and struct names do not always mirror each other: `OfBashTool20250124` takes `ToolBash20250124Param`, and `OfTextEditor20250728` takes `ToolTextEditor20250728Param`. Web search and code execution are server-executed, while the studio's helper must handle the `tool_use` blocks for bash and text editor locally.